`accessible-email-template` is one of the skills in Email Template Design – Automations.app, a Claude marketplace plugin for building HTML email templates. The plugin's listing says that this skill improves email template accessibility. The areas that it covers are logical reading order, headings, alt text, contrast, dark mode, and usable links and buttons.